**Generic vectors and rank-1 matrices in the math-olympiad skill**

"Construction Patterns" is the title of `known_constructions.md`, a reference file of the math-olympiad skill in the math-olympiad plugin (GitHub repository anthropics/claude-plugins-official). It collects methods for finding optimal constructions, namely spread vs cluster, the moment curve for distinctness, and recognizing √n structure from brute force. The moment curve pattern is its linear algebra entry.

Some problems call for n objects in ℝ^k in which any k are independent, or which meet a similar genericity condition. The moment curve supplies them. It is the family of vectors

```
(1, t, t², ..., t^{k-1})
```

indexed by a parameter t. Taking n distinct values of t gives n vectors. Any k of them form a matrix whose determinant is a Vandermonde determinant, which is nonzero, so those k vectors are linearly independent. In ℝ^3, for instance, the vectors are `(1, t, t²)`, and any three with distinct t are independent.

Other problems need matrices instead of vectors. For these the file proposes rank-1 idempotents, that is, rank-1 matrices equal to their own square:

```
A_i = v_i w_i^T
```

Each `A_i` is the projection onto `span(v_i)` along a complementary hyperplane. This construction converts genericity of the vectors into conditions on commutators, where the commutator `[A_i, A_j]` is zero exactly when the two matrices commute. The file states that `[A_i, A_j] = 0` if and only if a specific determinant vanishes.

Neither technique comes attached to a solved problem. The file is reserved for construction techniques and excludes solutions, and it directs that any line of the form "the answer to Problem X is Y" be deleted.